**PDF document block with citations enabled**

A PDF document block with citations enabled sends a PDF to Claude and asks Claude to track where in that file it finds information. Its `source` object has type `base64` and media type `application/pdf`, with the file content in `data`. The `title` and `citations` fields sit beside `source`. In Python, for Claude on Google Cloud's Vertex AI:

```python
{
    "type": "document",
    "source": {
        "type": "base64",
        "media_type": "application/pdf",
        "data": file_bytes,
    },
    "title": "earth.pdf",
    "citations": { "enabled": True }
}
```